Hollis, a platform engineer, assembled a certificate bundle by hand so that Claude Code would trust the company's own certificate authority (CA). Some connections still fail, and he suspects a bad paste somewhere in the file.

Claude Code reads custom CA certificates from the `NODE_EXTRA_CA_CERTS` file and uses only the certificates it can read in full. It says which situation applies:

```
Claude Code used only the certificates that it could read in full from the NODE_EXTRA_CA_CERTS file
Claude Code ignored all of the NODE_EXTRA_CA_CERTS file: it holds no certificate that Claude Code can read
```

The first message means that only the fully readable certificates are in use, so any that could not be read in full were left out. The second means the whole file was ignored. Either one sends Hollis back to the file's contents.